Within, a plugin in the Claude marketplace, states an aim for the answers an AI assistant gives with it: its listing says users can "ground answers in how your business actually runs — not generic guesses." The claim is the listing's own, and it sits alongside the plugin's connection to the user's Within workspace and the organization's processes.